The Ask-Once, Then Route Convention governs how the `pre-meeting` skill in the Claude for Financial Advisors plugin handles two connected tools that could supply the same data for a household, such as two CRMs or two portfolio platforms. The order is fixed. Claude identifies the household in one system, asks the advisor once which system is the book of record (the authoritative one), using a single question that covers every overlap, and then reads only from the system the advisor named. Reads for data that doesn't overlap go out as usual.